`/claude-api latency-optimize` verifies existing features before it looks past them. When a user says "we already stream and cache, what's left?", the workflow does not re-teach streaming or caching. It checks the code or logs of the Claude API application to confirm that these features really work, for example that cache reads are above zero. After that check it lists the other changes that fit, a line each, ending with any paid lever marked as costing more.